After three years on the same Claude model, a veterinary clinic's appointment-triage assistant is due for an upgrade, and the practice owner wants the monthly bill to go down at the same time. The developer has two hundred past messages with the correct urgency label attached to each.

Those labeled messages are an eval, a scored test of output quality, and having one makes an eval-driven cost-reduction search the right approach. The search aims to lower cost while keeping quality equal or better, and its typical setting is this one: a Claude-powered app migrating from an older model and prompt to a current one. The developer checks caching health first, audits the old prompt and request parameters next, and then explores combinations of model and effort. The procedure assumes the eval exists. An app without one follows a separate no-eval checklist that leaves the model change for last.